# Timeline: an RFQ after the questions are drafted

The `customer-inquiry-intake` skill in the Claude for Manufacturing plugin (repository `anthropics/claude-plugins-official`) reads a customer's request for quote (RFQ), drafts questions about its gaps and gives a provisional bid/no-bid recommendation. The stages below follow an inquiry from that point.

**1. The questions go out.** The skill drafts them as sendable text, and the estimator sends them. That act is the first approval gate of the workflow that the skill calls Chain 1. Microsoft 365 is read-only by default, no mail is sent on anyone's behalf, and nothing is written back to the ERP.

**2. A clock starts.** It runs from `questions_sent_at`. If no send was recorded, it runs from `received_at`, and the skill says so.

**3. Each later run checks the clock.** Whenever this skill or `rfq-to-quote` runs, it reads `stale_after` from the Open work page, so a new chat surfaces stale inquiries with nothing attached.

**4a. The customer answers.** The answer counts as new source material. It re-enters at step 2 (extraction) with its own source reference, the gaps register shrinks, and step 6 scores the bid/no-bid again. The answer revises the existing inquiry through the same mechanism as a revised RFQ and never opens a new one. If the recommendation flips, Claude is told to state plainly that it changed and why, since a silent reversal between two readings is worse than either version.

**4b. The customer stays quiet.** Once a configurable interval has passed with no reply, the inquiry is surfaced as stale, with its provisional recommendation and still-open questions attached. The estimator then either quotes it with exclusions or drops it deliberately. An inquiry that has already been declined is never surfaced as stale.